**Which dotnet commands do what when starting a Claude app?** *I can follow steps, but I'd like to know what each one is for.*

The standard C# quickstart for the Claude API uses three commands with one edit in between:

```bash
dotnet new console
dotnet add package Anthropic
# edit Program.cs
dotnet run
```

Between them, the first two commands provide the `.csproj` project file and the package reference to `Anthropic`, the official Anthropic SDK for C#. Your own work goes in `Program.cs`: `using` statements followed by top-level statements that create an `AnthropicClient` and send a request. `dotnet run` then executes the program. Because the project file already references the package, `Program.cs` needs no package directive of its own.